**How to send a local photo to Claude with the Anthropic Python SDK**

These steps follow the Claude Cookbook image tutorial, published March 3, 2024. They take a JPEG on disk and ask the model `claude-opus-5-5` to write a sonnet about it through the Claude API.

**1. Install the packages.** In a notebook cell, run the line below. The `anthropic` package calls the API, `httpx` fetches images that live at a URL, and `IPython` supplies `IPython.display.Image` for previewing a picture in the notebook.

```
%pip install anthropic httpx IPython
```

**2. Turn the file into a string.** Base64 is a way of writing binary data as text. Open the file with mode `"rb"`, read its bytes, pass them to `base64.b64encode`, and call `.decode("utf-8")` on the result.

**3. Build the message.** The user message's `content` is a list of blocks. The image block has `"type": "image"` and a `source` object that holds the encoding, the media type and the encoded string.

**4. Call the API and print the reply.** Create the client with `Anthropic()`, call `client.messages.create` with a model, a `max_tokens` value and the messages, then join the text blocks in `response.content`.

```python
import base64
from anthropic import Anthropic

client = Anthropic()

with open("../images/sunset.jpeg", "rb") as image_file:
    binary_data = image_file.read()
base64_string = base64.b64encode(binary_data).decode("utf-8")

message_list = [
    {
        "role": "user",
        "content": [
            {
                "type": "image",
                "source": {"type": "base64", "media_type": "image/jpeg", "data": base64_string},
            },
            {"type": "text", "text": "Write a sonnet based on this image."},
        ],
    }
]

response = client.messages.create(model="claude-opus-5-5", max_tokens=2048, messages=message_list)
print("".join(block.text for block in response.content if block.type == "text"))
```

In the tutorial's run, `claude-opus-5-5` answered the sunset photo with a sonnet titled "Lighthouse at Dusk".